Atomic Red Team is an open-source library of small, safe tests mapped to techniques in MITRE ATT&CK, a standard vocabulary of attacker techniques. Anthropic's post "Preparing your security program for AI-accelerated offense" suggests running a handful of these tests and checking which ones the organization's existing logging actually detected. Anthropic describes this as a one-afternoon exercise that produces a concrete coverage map.